A finance partner at a logistics company notices that an AI tool which started as a trial in one department now shows up across several teams. In the budget review, the chief operating officer asks three things: which people are using it, how much it costs, and whether it is paying off.

Anthropic's description of its webinar "Claude in Microsoft Foundry: control the cost, prove the value" describes this stage. It says Claude adoption in Microsoft Foundry is moving from pilots to production across entire organizations, and that leaders want to know who's using Claude, what it costs, and how it's paying off. The technical session, scheduled for November 12, 2026, from 10:00 to 11:00 AM PT, was planned to answer all three of those questions, which match the ones the finance partner was handed.